Helper-driven features such as chat, share, recording or transcription are one reason to choose a particular flow in Claude's partner-built Zoom plugin. Two other conditions point to the same flow: the team is building iOS/Android mobile session experiences in Flutter, or it wants full control over the UI/UX instead of the Zoom Meeting UI. The plugin, found in the anthropics/knowledge-work-plugins GitHub repository, calls this use case Flutter Video Sessions.